Values that a Slack channel inherits from its workspace are missing from the channel's stored configuration, so that record can't say how Claude is actually configured there. A `null` for `enabled` means that the on/off state is inherited, and the way to find the result is to read what applies in the channel. The stored-only record is the `settings` field of a channel in the Claude Tag API (beta, Claude Enterprise only), which controls Claude Tag, Claude's teammate role in Slack.